**Q: I've got a Claude Tag bundle set up, and now I'd like to add a credential to it and then check which credentials it holds. What does that look like in the Anthropic TypeScript SDK?**

Call `create` and `list` on the beta resource `client.beta.organization.claudeTag.bundles.credentials`. Both take the bundle's ID as the first argument, and `params` stands for the request parameters.

```ts
const { credentials } = client.beta.organization.claudeTag.bundles;

const credential = await credentials.create(bundleID, { ...params });
const page = await credentials.list(bundleID, { ...params });
```

`create` sends POST /v1/organizations/claude_tag/bundles/{bundle_id}/credentials, adds the credential to the bundle and returns `BetaClaudeTagBundleCredential`. `list` sends GET to the same path and returns `BetaClaudeTagBundleCredentialsPageCursor`.